# How to make Claude Desktop updates install sooner

This guide is for administrators of third-party (3P) Claude Desktop deployments that keep auto-update on.

**1. Start from the default.** An update that is still not installed 72 hours after it was downloaded triggers an enforced restart. The app waits for 10 minutes of user inactivity first and posts a notification one minute ahead. Enforcement is always on, and the clock runs only while Claude Desktop is open on a computer that is awake.

**2. Shorten the window with `autoUpdaterEnforcementHours`.** Give the key a value from 1 to 72 hours; anything above 72 is rejected. It only brings the deadline forward and never delays an update, which usually installs before the window ends.

**3. Accept the two side effects.** Once `autoUpdaterEnforcementHours` is set, the restart comes as soon as the window ends and no longer waits for a pause in user activity. An automatic update also skips the wait of up to 12 hours that it otherwise makes on a Low Data or metered network.

**4. Cover idle devices with `autoUpdaterIdleRestartHours`.** Some machines sit unused with a Claude window left in front. This key lets the update install sooner on them. Choose a number of hours below the enforcement window, for example 4 when the window is 24. Either key can be set without the other.

**5. Expect two remaining waits.** Whether or not `autoUpdaterEnforcementHours` is set, the enforced restart holds back while Claude is working on a task, and also while the update server gives no answer.